**Usage fields for Claude prompt caching**

`cache_read_input_tokens` counts tokens retrieved from the cache, and `cache_creation_input_tokens` counts new tokens written to it. Together with `input_tokens`, the uncached tokens after the last cache breakpoint, they give the total input of a Claude API request:

```text
total_input_tokens = cache_read_input_tokens + cache_creation_input_tokens + input_tokens
```

Monitoring the two cache fields in the API response shows how effective a prompt caching strategy is.